After recording several updates on a closed acquisition, an associate general counsel has two questions. Where does all this progress get saved between sessions, and how will she know what each update altered?

The integration-management skill, part of the corporate-legal plugin in Anthropic's anthropics/claude-for-legal repository, keeps its state in one YAML tracker file per deal:

```
~/.claude/plugins/config/claude-for-legal/corporate-legal/deals/[code]/integration-tracker.yaml
```

Here `[code]` is the deal code. The file is created when the skill runs with the `--init` flag, and it is loaded on later runs if it exists. The skill both reads from it and writes to it.

For her second question, the skill tells Claude to do two things after any write to the tracker: show a summary of the changes and surface any new flags. Each update she makes is therefore meant to come back with an account of what changed.